**Architecture decision record: controlling spend in the research assistant's long conversations**

**Status:** accepted.

**Context.** Our research assistant holds long multi-turn conversations over the Claude API. Three ideas for lowering spend were raised: prune old turns in our client before each request, lower the effort setting, and split the work across several models. One proposal cited a saving measured in Anthropic's published cost-optimization runs.

**Decisions.**

1. *History pruning waits on a validity check.* Anthropic's Preserved thinking page decides which edits to conversation history are valid. The draft implementation followed a client-side prune recipe, and such recipes in the cost guide and the cookbook were written without accounting for preserved thinking. The author compares the planned edit with that page before any merge.

2. *Effort and the multi-model split are deferred.* Both are tradeoff levers, as are budgets and model choice. All four buy savings with intelligence: each alters what the model is able to do, and one pushed too far costs quality. They come last, after the levers that leave quality intact, such as prompt caching and loop hygiene.

3. *Published savings are not planning numbers.* Figures from Anthropic's runs give the direction and approximate size of an effect, with no guarantee attached. We treat a saving as real only after validating it on this project.

4. *Changes are tested singly.* We have an eval that checks the assistant's answers, so optimization proceeds as a hillclimb. Each lever is changed on its own, run against the eval, then kept or reverted.

**Consequences.** The work takes more releases than one combined change would. Every result in the log is attributable to a single lever and measured on our own traffic.